**Switching off automatic compaction for a single run**

Omar, a QA engineer, likes Claude Code condensing long conversations most days. For one session in which he reproduces a tricky bug, he wants that to stop. His workaround has been to edit his settings file before the session and change it back afterward.

Claude Code has a per-session override for this: the `DISABLE_AUTO_COMPACT` environment variable turns auto-compact off for one session. His `autoCompactEnabled` setting, which controls automatic compaction and defaults to `true`, can stay as it is.

The two controls combine in one direction only. Whichever of them turns auto-compact off, the other can't turn it back on. With `DISABLE_AUTO_COMPACT` turning it off, `"autoCompactEnabled": true` doesn't revive it. If Omar's settings contain `"autoCompactEnabled": false`, the variable can't re-enable it either, so he would have to change that setting itself.